Once a user is sending their screen through the Zoom Video SDK for Web, the app may need to hold the share, pick it back up, or end it. Each action has its own method on the media stream object `stream`. Holding the share is done with `pauseShareScreen()`, picking it up again with `resumeShareScreen()`, and ending it with `stopShareScreen()`.

```javascript
// Pause
await stream.pauseShareScreen();
// Resume
await stream.resumeShareScreen();
// Stop
await stream.stopShareScreen();
```